**Worked Example: Matching Requests to Playground Templates**

A developer who uses the Playground plugin, which generates interactive single-file HTML explorers, has three things to look into. The plugin's skill is invoked with `/playground` followed by the subject to explore. The first two requests below are example prompts from the plugin's Claude marketplace listing.

The first job is a database query, so the developer types:

```
/playground build a SQL query explorer for my users table
```

This request falls within the purpose of the Data Explorer template, which is for constructing SQL queries as well as API calls and regex patterns. Had the question been about the look of buttons, cards or typography, the relevant template would have been Design Playground, which exists for exploring visual components.

Next comes a set of code changes to check:

```
/playground create a diff review tool for my PR changes
```

Here the matching template is Diff Review, whose purpose is line-by-line code review.

The third job is to understand how the parts of the project connect. Reading changes line by line does not answer that, so the template to look at is Code Map, which visualizes codebase relationships and data flow.

Two other prompts in the listing use the same pattern for different subjects: "create a playground for button design styles" and "make an interactive concept map for machine learning fundamentals".